Someone about to meet a client or prospect may want the history of the relationship from the customer relationship management (CRM) system, the holdings and recent activity, some market context and a suggested agenda gathered in one place. That collection is the briefing pack that the Meeting Prep Agent plugin, found in the Claude marketplace, describes in its listing. The component that assembles it, intended for use before any client meeting, is called meeting-prep-agent.